**Redirects and a Claude Code LLM gateway**

A redirect in front of an LLM gateway for Claude Code is something to avoid. On inference requests, it can drop the request body or strip the credential header. Model discovery, the feature that populates Claude Code's model picker from the gateway, treats any redirect as a failure so that the credential cannot leak to a redirect target. Give developers the exact HTTPS address the gateway serves.